**Continue with Claude and Use a different login: when they match**

**Continue with Claude** and **Use a different login** are the two options in the dialog box that Claude shows for beta connector sign-up. If both produce the same result, begin with the browser: when it is logged in to your product, your server might jump to its permission screen either way, so log out and retry. The last item to inspect is your code for the `idp_hint` parameter, which the server might not be reading.